An iOS developer poking through her Mac's Application Support folder finds what looks like a duplicate of Claude's helper program and wonders why the app would keep two.

The second one has a purpose. Claude Desktop on third-party (3P) runs Code sessions through a signed binary called the agent helper, and on macOS a Code session can start it from a copy at this path:

```
~/Library/Application Support/Claude-3p/claude-code-fixed/<a or b>/claude.app/Contents/MacOS/claude
```

The helper's regular location, under `claude-code/<version>/<build-id>/`, includes a folder name that differs from build to build. The `claude-code-fixed` path stays the same when the helper updates. Because it doesn't move, macOS doesn't ask her to approve screen capture again after each update.